**We use Claude Platform on AWS. Do I update an environment with the same bearer-token request as on api.anthropic.com?**

The host and authentication differ. On Claude Platform on AWS, the beta Update Environment request goes to a regional `aws-external-anthropic` host and is signed with your AWS credentials using curl's `--aws-sigv4` option. It also carries a session token header and a workspace ID header:

```bash
curl https://aws-external-anthropic.$AWS_REGION.api.aws/v1/environments/$ENVIRONMENT_ID \
    -H 'Content-Type: application/json' \
    -H 'anthropic-version: 2026-10-21' \
    -H 'anthropic-beta: managed-agents-2026-04-01' \
    --aws-sigv4 "aws:amz:$AWS_REGION:aws-external-anthropic" \
    --user "$AWS_ACCESS_KEY_ID:$AWS_SECRET_ACCESS_KEY" \
    -H "x-amz-security-token: $AWS_SESSION_TOKEN" \
    -H "anthropic-workspace-id: $ANTHROPIC_AWS_WORKSPACE_ID" \
    -d '{
          "description": "Python environment with data-analysis packages."
        }'
```

The `anthropic-version` and `anthropic-beta` headers match those of a direct Claude API call.